At `xhigh` effort on a streamed request, allow 64,000 output tokens for a server-written summary; at `max` effort on a streamed request, allow the model's output limit. The general recommendation is 16,000 or more. Going too low has a specific cost on the Claude API: the summary is cut off and the response contains no `compaction` block. These numbers are the recommended `max_tokens` values for an on-demand compaction request (beta `compact-2026-09-04`).